**`Button` element in a Claude Code mod**

`Button` is one of the controls, the elements that take input in a Claude Code mod's interface. It runs the callback passed as `onPress`. In its default form, a `Button` draws its `label` in brackets, so the JavaScript below shows `Save` with brackets around it. The `noop` function stands in for the mod's own callback:

```javascript
const noop = () => {}

Button({ key: 'save', label: 'Save', onPress: noop })
```